A school district's enrollment helper has a PHP parent portal and a C# staff desktop app, both calling the Claude Messages API. A new hire searches both repositories for `tool_choice`, finds nothing, and concludes that neither app controls function calls.

The setting may well be there under another spelling. `tool_choice` is the parameter that decides whether Claude calls a tool and which one, and four SDKs write its name differently:

| SDK | Name |
| --- | --- |
| Java | `toolChoice` |
| PHP | `toolChoice` |
| C# | `ToolChoice` |
| Go | `ToolChoice` |

So the portal should be searched for `toolChoice` and the desktop app for `ToolChoice`, while Python code uses `tool_choice`. The parameter has four options under every spelling: `auto`, `any`, `tool` and `none`. If the search still turns up nothing in a request that provides tools, the default `auto` applies.